**Q: Our provisioning script fetches each Managed Agents agent first because update needs the current version number. Any way to skip that read?**

The version isn't required. In Claude Managed Agents (beta header `managed-agents-2026-04-01`), `agents.update` treats the agent's current `version` as an optional concurrency key. If you omit it, the update applies unconditionally and the server increments the version for you, so the script doesn't have to read the agent just to write it back. In Python:

```python
BETAS = ["managed-agents-2026-04-01"]

updated = client.beta.agents.update(
    agent.id,
    system="You research science standards. Cite each standard's code.",
    betas=BETAS,
)
print(updated.version)
```

Omitting it suits a case where a single flow owns the agent. If concurrent writers are possible, keep supplying `version`, because a mismatch then returns a 409.